The tail of a Claude API workload, its hardest tenth of tasks, is where candidate models should be compared. Median tasks hide the differences: every model looks similar on them and the cheapest looks best. The bill, however, is decided by the tasks that the cheap model fails. Spend concentrates in the tail even when nothing fails, as in one 20-problem research run where two problems carried 43% of the spend.